At a property-management software company, an administrator recorded a Claude security setting as done, yet the developer's script still reports a failure for it. The developer is about to look for a caching bug.

First he should look at the kind of control. In Security posture, the claude.ai page that compares settings with Anthropic's recommendations, an automatic control has a check of its current value against the recommended value. A person can also attest to it, recording a statement such as Completed (`completed`), whatever the check finds.

In the response of the Compliance API's current-results endpoint, an automatic control attested as Completed while its check fails is `failed`. The script is reading `rating` correctly. The useful follow-up is to have the administrator compare the actual setting with the recommended value.